Omar maintains developer workstations for a web agency and is reconciling a list of processes that skipped the mandatory sandbox script. Two entries puzzle him: a pane that appeared when a developer ran Claude Code with `--worktree` and `--tmux` together, and a helper tied to Chrome.

Both are expected gaps. `CLAUDE_CODE_PROCESS_WRAPPER` (Claude Code v2.1.208 or later) puts a corporate launcher in front of the processes that Claude Code starts from its own binary, and neither of these is started that way. The relaunch that `--worktree` combined with `--tmux` performs is started by the terminal multiplexer. The native-messaging host that Claude in Chrome registers is started by the browser.

Omar should record both as outside the launcher. The worktree pane differs from the split-pane teammate sessions of agent teams in tmux or iTerm2, which Claude Code's binary does start and which the launcher covers from v2.1.210.